`ResultMessage`, the final result message of the Python Agent SDK, is delivered once per background-task notification even when Claude Code answers several notifications in a single turn, which it can do when the tasks finish close together. The messages arrive in order, and each has an `origin` whose `kind` is `"task-notification"` (the `origin` field requires SDK 0.2.137 or later). All but the last have `num_turns` set to `0` and an empty `result`. The last one carries the turn that answers them all.